In the AI Fluency Index report of February 2026, Anthropic set out three planned directions for future work. The first was "cohort analyses" comparing new users with experienced ones to see how familiarity with AI correlates with fluency development. The second was qualitative research on behaviors not directly observable in Claude.ai conversations. The third was causal questions, such as whether encouraging iterative conversations leads to greater critical evaluation or whether other interventions would encourage it more effectively.